**Q: A colleague told me that Dagster+ MCP has just a couple of tools for issues, one to create an issue and one to attach a link. Did she get that right?**

She did. Dagster+ MCP, the plugin in the Claude marketplace for investigating and acting on a Dagster+ deployment, includes two tools for issues:

```
create_issue
add_link_to_issue
```

Among the plugin's 24 listed tools, these are the only two with "issue" in the name. The remaining 22 are tools for runs and launching work, alert policies, assets, metrics and deployment information, such as `get_run_logs`, `list_alert_policies`, `get_assets` and `get_deployment_info`.